An account manager's customer agreement requires prompt notice whenever bad parts ship. He worries that while the floor is busy sorting parts, nobody will remember to write to the customer.

The claude-for-manufacturing plugin's nonconformance report (NCR) contract removes that dependence on memory. The customer notification draft is chained straight off containment, the list of where suspect parts are, so nobody has to do it separately under time pressure. The boolean `notification_drafted` is required when `escape_occurred` is true (parts are at or past a customer) or when `escape_possible` is true (shipment is plausible but unverified). In the second case the draft is conditional on the shipment check finding parts shipped.

`notification_deadline`, a timestamp with zone or null, records the contractual clock, which is often 24–48 hours. In the contract's words, "Missing that window is a bigger problem than the defect."